**Do Go tool runner handlers run one at a time?**

*My handlers ask for approval before acting. I've assumed that when Claude requests several tools in one turn, the Go runner calls them in sequence, so I only ever have one approval in flight. Safe assumption?*

It isn't. In the Claude API Go SDK's beta tool runner (`BetaToolRunner`, from the `toolrunner` package), the handlers for a single turn run concurrently. A handler is the function you supply to execute a tool, and it is also where approval checks must live, because the loop around the runner can't deny a call.

If Claude asks for two gated tools in one turn, your approval function may be invoked twice at the same moment. Write it to be safe under parallel calls, including any shared state or user prompt that it touches.